The team chat bot of a small architecture-photography agency posts "out of funds" as soon as the running cost of its image-captioning agent equals the limit. Now and then the agent carries on working after that message.

The bot is comparing the wrong thing. In Claude Managed Agents, the reported `list_cost` (the session's spend at public list rates) is rounded to the nearest cent, and it can sit up to half a cent above or below the exact amount. The session budget is enforced against exact amounts. A session at an exact $2.996 reports $3.00, which equals a `"300"` cap in cents, and yet it has not been paused.

Two signals are reliable: `stop_reason: budget_reached` on the idle session, and the 400 returned when a `user.message` is sent at the cap. The bot should post its notice on one of those and use `list_cost` for display.